The `x-should-retry` and `retry-after` response headers steer retries in the Anthropic PHP SDK. When a Claude API response includes `x-should-retry`, set to `true` or `false`, the SDK follows that value instead of the status code. The `retry-after` header governs timing: the SDK waits as long as it says before the next attempt. Otherwise the SDK uses a short exponential backoff between attempts.